Rust, Golang, GitHub Actions and the Claude Platform, together with an in-house agent orchestration platform called Oz, make up the technology stack that a claude.com article of August 26, 2026 gives for one developer-tools startup. The startup dates from 2020, and its founder and CEO is Zach Lloyd. It is Warp, maker of an AI-powered terminal and agentic development environment.